# Three Mismatches Compared: Build, Identifier and Deep Link in the Zoom Contact Center Android SDK

The Zoom plugin, a partner-built Claude plugin in the anthropics/knowledge-work-plugins GitHub repository, has an Android troubleshooting guide in its contact-center skill. In three of the guide's entries, something in the app fails to match what is expected of it. The entries differ in their symptom, in the part that is wrong, and in what that part must be checked against.

**The build against the SDK package.** The symptom is a `NoClassDefFoundError` or a viewBinding error. According to the guide, expected dependencies or the view binding configuration are missing. Two references settle the matter: the SDK package's module requirements, which the app should match, and the current SDK release notes, with which the build configuration should align.

**The identifier against the use.** Here the symptom is a video or chat UI that does not open, and the fault lies in `ZoomCCItem`, which holds the wrong identifier type. The guide's rule is that `apiKey` serves scheduled callback and campaign, whereas `entryId` serves chat, video and ZVA. A video or chat UI therefore calls for `entryId`.

**The manifest against the URL.** A rejoin link that opens the browser but not the app marks the third case. A deep link is a URL meant to open an app, and the guide blames a mismatch in its host or scheme. The fix is to align the intent filters in the Android manifest with the format of the generated rejoin URL.